An accountant sent six messages to Claude in Excel this morning, yet the colleague who watches the firm's model endpoint counted more than six requests from her laptop. They suspect a retry loop.

Extra traffic can come from the helper requests of Claude for M365. These are requests that the add-in sends, besides chat messages, to the same model endpoint. Three kinds exist in every Office app. One summarizes a long conversation. Another writes the status line shown while Claude thinks. The third, sent only when memory is on, checks an entry before Claude saves it. Word, PowerPoint, and Outlook have further kinds of their own.

To tell them apart from her chat, the colleague can compare session IDs. A chat message uses the conversation's ID, while a helper request's session ID is made from its kind, the device identifier, and the UTC date.